Priya maintains a Model Context Protocol (MCP) server for her museum's collections team. One of its tools pulls catalogue notes and needs a short written description of each object, but the server has no connection to any language model. Meanwhile, the MCP client that her colleagues use to reach the server can already talk to Claude.

The MCP feature that fits is sampling. Sampling lets an MCP server access a language model like Claude through a connected MCP client. Priya's server never calls Claude directly. It writes a prompt, asks the client to make the call on its behalf, and receives the generated text back. Code is needed on both sides: the server requests the generation with `create_message`, and the client supplies a sampling callback that handles the request.